"Task 14's expected answer looks stale, the library changed its default in v3" is actionable, while "some labels may be stale" is not, which is why an eval audit should cite a file, function, task ID or transcript line. Listing every minor deviation buries the important findings, so only the few most relevant belong in the report, and finding nothing wrong is a valid result to state openly. For small fixes (a pinned seed, a status field, string normalisation, logging the usage block), Claude offers to do the work. These rules are in `audit.md` of Anthropic's eval-audit-and-sweep skill.